**I use AI to look things up for my business, but I never know how far to trust the answers. Would Anthropic's small business course help with that?**

It addresses that directly. In the Claude Academy course "AI Fluency for small businesses", you apply the Description-Discernment loop to real research. The loop pairs two competencies from the course's 4D Framework (Delegation, Description, Discernment, Diligence). You practice crafting effective, context-rich prompts, and you practice critically evaluating the AI-generated research before acting on it. One lesson is devoted to this loop.